Output lines from `evals/run_eval.py`, the eval runner in the support-desk example of anthropics/single-agent-loop-kit, show whether a call reached the model. A line ending in `pass` or `FAIL` means the model answered. `ERROR` means the call did not go through, with a message saying why, and it has to be sorted out before continuing. `APIConnectionError` means the request never left the machine: a firewall, a proxy or Claude Code's sandbox is blocking `api.anthropic.com`. With sandboxing on, that host must be allowed, or eval runs that Claude Code launches fail the same way.